**Q: What's actually in the bufo pack for claude-desktop-buddy?**

Fifteen GIFs and one manifest. The bufo character pack lives in `characters/bufo` in Anthropic's claude-desktop-buddy repository, and it gives a frog appearance to the ESP32 desk pet that reacts to permission approvals and interaction with Claude. That pet has seven states, and the manifest maps the GIFs to those seven states. The number of GIFs is higher than the number of states because a state can have more than one clip: the idle state in the bufo pack has nine variants. Bufo is presented as one example of a character pack, so the folder also shows what such a pack consists of.